The recency penalty in the lead-triage skill (Anthropic's Small Business plugin) is subtracted from a HubSpot lead's composite, the overall 0–100 score. Its size depends on when the last activity on the lead took place:

| Last activity | Subtract |
|---|---|
| <24 hours ago | −25 |
| 1–3 days ago | −10 |
| 4–7 days ago | −5 |
| >7 days ago | 0 |

The skill reads the date from `notes_last_updated`, which HubSpot labels "Last Activity Date".